Staying on top of deadlines, surfacing risks and moving work forward faster are the three benefits that one Claude marketplace listing claims for its AI-powered work management agent. That listing belongs to the Adobe Workfront plugin, and it invites readers to "Make Adobe Workfront a native part of your AI workflow". These benefits are the listing's own description of the plugin.